A debate coach has students prepare both sides of a tax policy motion with Claude. No request has been turned down, so she assumes the material is even-handed and needs no further look.

The concept she needs is political bias, which Anthropic defines as a model favoring one political perspective over another. It comes in an obvious form, such as refusing to explain one side of an issue when asked. It also comes in a subtle form, such as giving a more detailed answer to one viewpoint than to another.

Her check so far covers only the obvious form. To cover the subtle one, she should lay the case for the motion next to the case against it and compare how much detail each received. A thorough brief for one team and a thin one for the other would be political bias even though nothing was refused.